**Keeping a foreground-only tool in a Claude Code subagent**

Some built-in tools work only when a subagent runs in the foreground, which happens when Claude waits for it. Background is the default in Claude Code, and background subagents get fewer built-in tools. Before arranging for Claude to wait, delete any `background: true` field from the definition, as that field holds the subagent in the background. If the tool isn't needed, take its entry out of `tools` instead. `CronCreate` is an example, and "Agent would be spawned with zero tools" files it under not available to subagents.